# Code review: Claude apps gateway settings for a Kubernetes deployment

A pull request proposes these values for a Claude apps gateway deployment on Kubernetes:

```
store.postgres_url               postgres://db-a.example.com,db-b.example.com/gateway?sslmode=require
store.max_connections            20
CLAUDE_GATEWAY_DRAIN_TIMEOUT_MS  110000
terminationGracePeriodSeconds    30
preStop hook duration            10 seconds
```

**Two hosts in the URL.** `store.postgres_url` takes one host. Replace the node list with the address in front of the nodes, such as a managed service's endpoint, a load balancer, or a virtual IP. Also set the readiness grace period, `store.readiness_grace_seconds`, to longer than a failover takes. Upgrade every replica to v2.1.282 or later first, because an earlier gateway refuses to start when it finds that key.

**`sslmode=require`.** This mode, which the Google Cloud guide uses, encrypts traffic without verifying the database's certificate. For verification, switch to `sslmode=verify-full`, choose a host name listed in the certificate, and add the database's CA certificate to the file named by `NODE_EXTRA_CA_CERTS`.

**A pool of 20.** The setting applies per replica: each one opens up to `store.max_connections` Postgres connections, and the default is five. Please show that the replica count multiplied by 20 stays at or below the connections the database has left for the gateway.

**Drain window raised alone.** The drain window is the time that a replica (gateway v2.1.274 or later) gives in-flight requests after `SIGTERM`. `110000` is valid, being a positive whole number of milliseconds, but it must rise together with the orchestrator's grace period. That is `terminationGracePeriodSeconds` here, and `stopTimeout` on Amazon ECS. Left at 30 seconds, the default on both platforms, it lets Kubernetes kill the gateway mid-drain.

**The right grace period.** It needs at least 5 seconds beyond the drain window, plus the `preStop` hook, because counting starts before the hook runs. That makes 110 + 5 + 10 = 125 seconds or more.